If replies in the Claude app are more thorough but slower than you need, and your usage limits arrive sooner than expected, one setting ties these effects together. Applying more thinking to a response consumes more time and more tokens, and the added tokens bring the limit closer. The setting that decides how much thinking Claude applies is called the effort level, and higher levels trade speed and usage for thoroughness.